Sensitive content inside a request or response body might be readable in log output from the Anthropic TypeScript SDK. Most bodies are written out when the log level is `'debug'`, the setting that records HTTP traffic. What the SDK does hide is a set of headers related to authentication. Among the ones it redacts are `x-api-key` and `authorization`.